`statusLine` and `fileSuggestion` are the Claude Code settings for a custom status line and a custom file suggestion command for `@` autocomplete. Claude Code first decides whether to turn both off entirely. It does so in two cases: managed settings (the settings an organization deploys) set `disableAllHooks`, or the folder isn't trusted under the workspace trust rule that also governs hooks in settings files. The decision about narrowing the two keys to managed settings comes second, after this check.